Playground, the Claude Console tool formerly named Workbench, supports every parameter of the Messages API. Anthropic stated this in the changelog entry that announced the rename. Because Playground is meant for trying a model or an API feature before writing any code, full parameter coverage means that any Messages API parameter can be exercised there first.